**About to share a channel with a vendor over Slack Connect, and Claude Tag is already on in it. Anything to check first?**

Yes. Where Claude Tag answers in a Slack Connect channel, treat the channel's instructions and everything Claude Tag can use there as available to the other company. The vendor's people can read its replies. They can also ask it for help with its connectors in that channel, unless you're on an Enterprise plan with `Who can tag Claude` set to `Only roles with Claude Tag access`. Before sharing, open the channel's page in the Claude Tag admin settings, review the access bundles listed, and remove the channel from any bundle you don't want used there. Do the same check before turning Claude Tag on in an existing Slack Connect channel.